Students submit scanned homework to a grading helper, which refers to the scans by link and to the PDF answer keys by uploaded file. Claude grades them without trouble. When the developer adds a step that measures each request first, that step is rejected.

The cause is the way the content is referenced. On the Claude API, the token counting endpoint (`messages/count_tokens`) returns an `invalid_request_error` for any `image` or `document` block whose source is `url` or `file`. The Messages API accepts those sources, which explains why grading works.

Images and PDFs have to be sent as base64 to be counted. For the measuring step, the helper encodes each scan's bytes and embeds them, as in this Python dictionary:

```python
{
    "type": "image",
    "source": {"type": "base64", "media_type": "image/jpeg", "data": image_data},
}
```

The answer keys likewise go in as base64-encoded PDFs.